Halfway through a nightly teardown job, the network dropped, and Wen cannot tell whether the step that turns off a workload identity federation rule for a test workspace went through. Her workaround has been to skip the rerun and investigate by hand the next morning.

She can simply run the step again. The Claude API's beta Remove Federation Rule Workspace endpoint is idempotent, meaning that the request succeeds even if the rule's enablement for that workspace was already removed. Repeating `DELETE /v1/organizations/federation_rules/{federation_rule_id}/workspaces/{workspace_id}` after an earlier success does not fail just because nothing is left to remove.

Wen's retry still needs valid credentials: an OAuth access token with the `org:admin` scope, from `ant auth login --scope org:admin` or a workload identity federation rule. An Admin API key is not accepted.